The `tool_choice` parameter has a restriction under programmatic tool calling on the Claude API, the feature that lets Claude call tools from code in a code execution container. It cannot name a tool whose `allowed_callers` field omits `"direct"`. A request that does so fails with an `invalid_request_error`. Two fixes exist: add `"direct"` to that tool's `allowed_callers`, or remove the tool from `tool_choice` and let Claude call it from code.